**Q: Once our district has Claude for Teachers, can we hand out logins to our high school students too?**

No. Claude for Teachers is for educators, not students, and student accounts aren't part of the offering. A school or district that sets up the free Claude Enterprise organization under Claude for Teachers is setting it up for its staff. The free access, which runs through July 30, 2028, is for verified US K-12 educators. Plan your seats and your rollout around teachers and school staff, and leave students out of the count.